A hobbyist building a video app for his chess club points his project at a copy of the video plugin stored on his own machine. The Android build stops with a complaint about a missing class, in code he never wrote.

The error is `ZoomVideoSDKDelegate not found`, and it is covered in the Flutter troubleshooting guide of the Zoom plugin for Claude, in Anthropic's knowledge-work-plugins repository. In a Zoom Video SDK Flutter app, the symptom is a build failure in generated plugin registration with this class missing:

```
us.zoom.sdk.ZoomVideoSDKDelegate
```

The guide's fix is to add the Zoom Video SDK Android dependencies in the host app module, meaning the app's own `android/app/build.gradle.kts` or the Gradle Groovy equivalent. This holds even when using a local plugin path dependency, as he does, so the local path does not replace the step. The guide follows the fix with a rebuild.